**Checking that a commerce agent's prompt is being cached**

A changed prompt prefix in Anthropic's Claude Commerce Agents shows up as a zero on the second turn of a conversation. To look for it, run two turns and inspect either the `turn_complete` event or the log line each model call emits on the logger of the runtime in use. The field that carries this signal is `cache_read_input_tokens`.